# How to Add, Check and Remove a Domain Entry in a Claude Tag Bundle

A domain entry is a rule in a Claude Tag Bundle that allows or blocks the requests it matches. You manage entries through the Claude Tag API, a beta that only Claude Enterprise organizations can use. Every call below needs an Enterprise Admin API key and the Claude Tag API headers, and the beta header value is `experimental-claude-tag-2026-10-21`.

All paths are appended to this base URL:

```
https://api.anthropic.com/v1/organizations/claude_tag/bundles/{bundle_id}
```

1. **Add the entry.** Send `POST /domains` with both required objects. `match` picks out the requests, and `action` is either `{"type": "allow"}` or `{"type": "block"}`.

   ```json
   {
     "match": {"hosts": ["status.example.com"]},
     "action": {"type": "allow"}
   }
   ```

2. **Save the ID.** The response is the new entry. Besides your two fields, it carries `type` (always `bundle_domain`), `id`, `bundle_id`, `match.condition`, `read_only`, `created_at` and `updated_at`. The `id` begins with `apr_`, and the two timestamps use RFC 3339.
3. **Check it.** `GET /domains/{domain_id}` fetches that one entry, and `GET /domains` returns the Bundle's entries as a paginated list.
4. **Change it.** An update is a `POST` to `/domains/{domain_id}`, and the updated entry comes back.
5. **Remove it.** `DELETE /domains/{domain_id}` deletes the entry and reports its ID in `bundle_domain_id`. That field is spelled `bundleDomainId` in Java, `bundleDomainID` in PHP and `BundleDomainID` in C# and Go.

Error messages and the API reference call the object a Bundle Domain, so that term in an error refers to a domain entry. The request fields also have language-specific names: C# and Go use `Match` and `Action`, and Rust uses `request_match` for `match`.